During a long agent run, nobody can sign off on each tool call. Claude Managed Agents (beta) can have the server examine every call and pick one of three outcomes: permit it, reject it, or hold it for approval. This provides no guarantee of human review, so tools needing a person's check beforehand take `always_ask`. Four safeguards should accompany server evaluation: an idle-session alert, a budget, a narrowly permissioned key and limited networking. The `permission_policy` type that turns on this evaluation is `auto`.